# Timeline of a transcribed session in the Zoom plugin's Windows Video SDK example

The anthropics/knowledge-work-plugins GitHub repository holds a partner-built Zoom plugin whose C++ example adds live captions to a Zoom Video SDK session on Windows. These are its stages, along with the failures that the plugin's guide describes.

**Construction.** `MyDelegate`, a subclass of `IZoomVideoSDKDelegate` that receives SDK callbacks, creates a `TranscriptionManager`, the example's wrapper for transcription, inside its constructor.

**Joining.** `onSessionJoin()` calls `StartTranscription()`. Should no messages follow, the guide says that either no one is talking or audio is unconnected, and it recommends connecting audio first:

```cpp
void onSessionJoin() override {
    sdk->getAudioHelper()->startAudio();  // Connect audio first
    transcription->StartTranscription();
}
```

**Starting.** Transcription may be unavailable when the feature has not been enabled for the session. The guide's fix is to test `helper->canStartLiveTranscription()` on the SDK's transcription helper and call `helper->startLiveTranscription()` only when it returns true.

**Running.** The delegate forwards four kinds of event to the manager:

| Delegate override | Manager method |
|---|---|
| `onLiveTranscriptionStatus(ZoomVideoSDKLiveTranscriptionStatus)` | `OnStatusChanged` |
| `onLiveTranscriptionMsgInfoReceived(ILiveTranscriptionMessageInfo*)` | `OnMessageReceived` |
| `onOriginalLanguageMsgReceived(ILiveTranscriptionMessageInfo*)` | `OnOriginalLanguageReceived` |
| `onLiveTranscriptionMsgError(spoken, transcript)` | `OnError` |

**Settling.** Caption messages carry one of three types. `ZoomVideoSDKLiveTranscriptionOperationType_N` marks interim text that can still change, `ZoomVideoSDKLiveTranscriptionOperationType_Update` marks a change to an earlier result, and `ZoomVideoSDKLiveTranscriptionOperationType_Complete` marks the final result.